**Writing raw JSON for Claude Managed Agents. To override one built-in tool, do I identify it with `name`, `type`, or both?**

`name` does the identifying. In the `configs` array of `agent_toolset_20260401`, set it to one of the built-in tools: `bash`, `read`, `write`, `edit`, `glob`, `grep`, `web_fetch` or `web_search`. The entry's `type` carries the same value as `name`. Requests may leave it out because the server infers it, while responses always include it. These two request entries mean the same thing:

```json
{ "name": "grep", "enabled": false }
{ "name": "grep", "type": "grep", "enabled": false }
```

Besides those identifiers, an entry takes `enabled` and `permission_policy`. The `web_search` and `web_fetch` entries go further and accept web settings as well.